**Q: First week with the Claude API. My Claude Sonnet 5.5 call returned `thinking.between_tools.display: Extra inputs are not permitted`. Is that dotted part a setting I have to find somewhere?**

It's a path that points at the problem in your own request. The message has the form `thinking.{type}.{field}`, so the middle piece is the thinking type you sent (`between_tools`) and the last piece is the field that doesn't belong (`display`).

When thinking is turned off with `"disabled"` or `"between_tools"`, the fields `display`, `budget_tokens` and `block_binding` aren't accepted, and the response is a 400 `invalid_request_error`. Delete whichever of them you have, not only the one named, so that the object looks like this:

```json
{
  "thinking": {"type": "between_tools"}
}
```